Ten minutes remain in a planning call, and the developer of a laundry-pickup assistant has to say whether the central AWS team must change anything before Claude safety data can land in the company's own bucket.

For Enterprise Frontier Safeguards (EFS, in beta) customer-owned storage, a single question to that team settles it: does a resource control policy (RCP), set at the AWS organization level, deny AWS STS actions to principals outside the organization?

If the answer is yes, the policy needs an exception for Anthropic's AWS account, `804820989669`. Anthropic reaches the bucket by assuming IAM roles from that account, and under such an RCP, AWS refuses those requests no matter what the roles' trust policies allow. If the answer is no, the organization's policies stay as they are, and the next task is creating the bucket and its KMS key.